**Q: I set something up in Claude Code and it's acting like my config doesn't exist. Is it just ignoring me?**

A: Usually the problem lies in what got loaded. When Claude Code ignores an instruction, or a feature you configured doesn't appear, there are three common causes: the file didn't load, it loaded from a different location than you expected, or another file overrode it. This applies to `CLAUDE.md` instruction files, settings, hooks, MCP servers and skills.

Inspect the session before you rewrite anything. Commands such as `/context`, `/doctor`, `/hooks` and `/mcp` show what Claude Code actually loaded, which helps you narrow down which of the three causes applies. Installation, authentication and connectivity problems are a separate area of troubleshooting.